The response of `POST /v1/agents` in Claude Managed Agents (beta) carries two values that the caller should store: `agent.id` and `agent.version`. The ID identifies the persisted agent configuration, so later runs reuse it instead of creating another. The version identifies one immutable state of that configuration. Together they fill in the object form that `POST /v1/sessions` accepts in its `agent` field:

```
{type: "agent", id, version}
```